At a bicycle rental company, product manager Hana is planning the support screen of the iPhone app. She asks her developer which kinds of contact the Zoom integration can offer and at what point in the code the choice is made.

The developer answers from the iOS lifecycle reference in the contact-center skill of the Zoom plugin, which is partner-built and kept in Anthropic's knowledge-work-plugins repository. In the Zoom Contact Center iOS SDK, service initialization begins by building a `ZoomCCItem`. The next step is selecting one of four channel types:

- `.chat`
- `.video`
- `.ZVA`
- `.scheduledCallback`

The choice comes second in the sequence, before the service instance is obtained, and it affects the following step, since the channel determines whether the item is populated with `entryId` or `apiKey`. Hana now has four options to consider for her screen.